**Minimum Anthropic Ruby SDK version for uploading files to Claude without a beta header?**

Version 1.64.0. The Claude Files API has left beta, and the Anthropic Ruby SDK exposes it as `client.files`, but using it that way requires SDK 1.64.0 or a later release. If your project is pinned to something older, upgrade the SDK before you switch your code over.

On 1.64.0 or later, you call `client.files.upload` to send a file and `client.files.download` to fetch one that Claude generated, and you leave out the beta header. Check the installed version first when you migrate code that still carries the old `files-api-2025-04-14` header, since the header-free path depends on that version.